To test his chat interface without a running agent, Yusuf wants a realistic mock of a suggested operation. He keeps guessing at field names and getting them wrong.

He can copy the example action instance from the Actions Specification (v2) of the Claude Agent SDK email-agent demo. An action instance is a template that the agent has filled in for one situation. The TypeScript example has eight fields:

```typescript
{
  instanceId: "act_" + generateId(),
  templateId: "send_payment_reminder_acme",
  label: "Send payment reminder to ACME Corp for Invoice #2024-001",
  description: "Invoice #2024-001 ($5,000) is 15 days past due",
  params: {
    invoiceNumber: "INV-2024-001",
    amount: "$5,000",
    dueDate: "December 15, 2024",
    daysPastDue: 15
  },
  style: "primary",
  sessionId: currentSessionId,
  createdAt: new Date().toISOString()
}
```

The `instanceId` is a generated ID with the prefix `act_`, `templateId` names the template being used, and `createdAt` is an ISO timestamp string.